**Installing the Claude Desktop .deb, and every missing dependency says `not installable` with `:amd64` on the end. What did I do wrong?**

You downloaded the `.deb` for a different architecture than your machine's. With the Claude desktop app on Linux (beta), the sign is that apt reports unmet dependencies and all of the missing ones show `not installable` with an `:amd64` or `:arm64` suffix.

Find out which architecture you have:

```bash
dpkg --print-architecture
```

Then download the Claude Desktop `.deb` that matches the output. Alternatively, install from Anthropic's apt repository, which selects the package for your architecture so that you don't have to choose.